**The Print.com connector for Claude**

Print.com BV publishes a connector, listed on the Claude marketplace, that brings the company's online-print platform into Claude. With it, a person can look through the Print.com catalogue, configure and price print products, get shipping estimates and manage orders by conversing with Claude in ordinary language. None of these steps requires leaving Claude.

The company describes its intended users through three examples: a print reseller pricing a job, a franchise business ordering a run of flyers, and a creative professional ordering a banner. What these users share is one question, which Print.com phrases as "what would this cost and when could it arrive?" Print.com says that the connector turns this question into an answer a user can act on in a couple of messages.

Work usually starts with choosing a product. The connector opens every product that is available to the user's own Print.com account, so the account defines what can be browsed. A user can drill into a product's details, including the complete set of configuration options for each SKU (stock-keeping unit, the identifier of an individual product in a catalogue). Someone who has not yet settled on a product can explore ready-made presets to see what is possible and find a starting point for the project.

The connector also covers orders that already exist. Users can ask Claude about the details of an order, or for information about their order history at Print.com.